Tool definitions occupy the first level of the Claude prompt cache, whose order is `tools` → `system` → `messages`. A change at any level invalidates that level plus every level after it. Since nothing comes before `tools`, modifying a tool's name, description or parameters invalidates the tools, system and messages caches together, which is the entire cache.